**Client-side compaction and Claude Fable 5.2**

*When chats get long, my code replaces old turns with a summary before the next Messages API call. Fine on Claude Opus 5. How do I learn whether it survives the migration?*

Test that code against `claude-fable-5-2` and fix every `prefix_binding_mismatch` entry you find. Expect compaction to be a culprit. On Claude Fable 5.2, editing earlier messages, rebuilding `system` or `tools`, or compacting on the client invalidates the thinking blocks that follow the changed content. A later request that includes such a block gets a 400 error, unless `prefix_mismatch_behavior` is `"drop_block"`, in which case the API drops the block.

Since your application builds the `messages` array, aim for append-only history: add new turns at the end and leave earlier content untouched.